A developer at an online tutoring company has embedded a Zoom meeting inside a React lesson page and wants the page to react when the student arrives, when the student leaves, and when the connection changes. She uses Component View, the embeddable option of the Zoom Meeting SDK for Web, where a client is created with `ZoomMtgEmbedded.createClient()`. The web reference in the Zoom plugin of Anthropic's knowledge-work-plugins repository subscribes to events on that client with `client.on`:

```javascript
client.on('connection-change', (payload) => {
  console.log('Connection state:', payload.state);
});

client.on('user-added', (payload) => {
  console.log('User joined:', payload);
});

client.on('user-removed', (payload) => {
  console.log('User left:', payload);
});
```

Each handler receives a `payload`. For `connection-change`, the state is in `payload.state`. The `user-added` event fires when a user joins, and `user-removed` fires when a user leaves.